Windows Filtering Platform (WFP) filters provide network isolation for Anthropic Sandbox Runtime (srt) on Windows (alpha). Two filters, optionally three, are installed machine-wide at each of `FWPM_LAYER_ALE_AUTH_CONNECT_V4/V6`. One is a PERMIT for loopback destinations inside the configured proxy port range, `60080–60089` by default. Another is a BLOCK for any connect whose token is the `srt-sandbox` account, including an AppContainer process started under that account. The optional filter is a second PERMIT, for loopback destinations on every port but one, and it is absent unless installed with `--allow-loopback`.